**Q: Could a missing trailing slash really break a connector? First time using an MCP tunnel in Claude Enterprise, and the proxy log shows status 308.**

Yes, it can. A `request completed` line with 301, 302, 307 or 308 means that your MCP server answered with a redirect, and the tunnel's proxy returned that answer unchanged. Work out the final path that the server redirects to and put exactly that path in the connector URL in claude.ai, including any trailing slash. For example, if the connector URL ends in `/mcp` and the server redirects to `/mcp/`, change the connector URL to end in `/mcp/`.